**Slow lookups eat the job's clock**

A wine distributor's agent matches thousands of labels to inventory. Some steps wait for the distributor's own server to answer, and that server handles lookups in a slow nightly batch. Jobs keep dying even though the agents did little actual work.

Each job is a workflow run in Claude Managed Agents (beta), the execution of a program that the agent wrote to run many agents. A run has a lifetime limit, which the agent can set when it starts the run. Time spent waiting on your client counts toward that lifetime, and so does time spent paused, so an idle run can expire too. The run then ends with this `result`:

```json
{"type": "error", "error": {"type": "timeout_error", "message": "..."}}
```

The developer can answer the lookups sooner, and can tell the agent to allow for the nightly wait when it sets the lifetime.